Fans of a boxing-history site read Claude's answers as they stream from a TypeScript server. Backup models cover most declined questions, yet a few refusals still reach the browser, and the developer wants to record why.

The TypeScript SDK's client-side refusal fallback middleware (beta) is created with `betaRefusalFallbackMiddleware()`. Its state is passed as a request option:

```typescript
const options = { fallbackState: new BetaFallbackState() };
```

For the diagnosis, the middleware has `onError`, an option found only in TypeScript. It is called when a streamed refusal reaches the application's code, and by default it logs the error. The `kind` value gives the reason and is one of `no_credit_token`, `chain_exhausted` or `request_failed`. Supplying a custom `onError` lets the site count each `kind` separately.